A three-statement model built from a 10-K or 10-Q should carry the same currency as the filing, even a non-USD one, with that choice recorded in the model's Assumptions tab. The currency is worked out ahead of extraction, from the cover page or header, from statement headers such as "in thousands of U.S. dollars", and from Note 1 (Summary of Significant Accounting Policies). This rule is Step 2 of `references/sec-filings.md` in the 3-statement-model skill of Anthropic's anthropics/financial-services repository.